A failure in allotropy's native parsing does not end the conversion of an instrument file to Allotrope Simple Model (ASM) format. Claude is instructed to record the error in a log for debugging and then switch to the flexible parser. The user is to be told that metadata completeness is reduced, and Claude should suggest exporting a different format from the instrument. That four-step procedure for handling parse failures comes from instrument-data-to-allotrope, a skill in the bio-research plugin of Anthropic's knowledge-work-plugins repository.